The SHA-256 fingerprint `1dff5fe420d49743fe444a04fc17f818eea856699dec2ebbc24df15602c74a58` belongs to an `ecdsa_p256_sha256` key that entered service on 2026-08-17. Anthropic lists it with the status of current signing key for checkpoints of the Access Transparency log, a beta feature read through the Compliance API. A verifier picks this key for a checkpoint's signature line by the first four bytes of the fingerprint, written as eight hex digits: key hash `1dff5fe4`.